**Q: I've written a few Claude Code hooks. Can a `PreToolUse` hook pass extra information back to the model, or is that not supported for this event?**

It is supported. Claude Code 2.1.9, released January 16, 2026, added support for `PreToolUse` hooks to return `additionalContext` to the model.

So the two names to remember are the hook event, `PreToolUse`, and the thing it returns, `additionalContext`. When your hook has information that the model should see, return it under that name, spelled with that exact capitalization. Any advice saying that `PreToolUse` hooks cannot supply context to the model describes versions before 2.1.9. You can check your own release with `claude --version`.